Developers using Claude Code went from writing code line by line to describing ideas and reviewing what Claude built, by Anthropic's account, and the company said it wanted every team to have that shift. That goal was its stated reason for releasing the Claude Sheets, Claude Whiteboards and Claude Data artifact types and upgrading interactive connectors, with Claude Meetings described as coming soon. The announcement appeared in the article "More ways to work with Claude: Sheets, Whiteboards, and Interactive Connectors."